**Running an internal investigation with plugin commands**

A new internal investigation matter is opened with `/employment-legal:investigation-open`. Documents, interview notes and observations go into it through `/employment-legal:investigation-add`, and questions about the open log are put with `/employment-legal:investigation-query`. The privileged memo is drafted or updated by `/employment-legal:investigation-memo`. When a particular audience needs its own summary drawn from the memo, `/employment-legal:investigation-summary` writes it. These five commands are the investigation skills of Anthropic's Employment Counsel Plugin, `employment-legal`, in anthropics/claude-for-legal.